**Two keys in `.env`, and one is already named `ANTHROPIC_API_KEY`**

*Surely `ant` should get the `.env` line with the matching name? This is self-hosted Claude Managed Agents on Docker Compose.*

The matching name is misleading. The `ANTHROPIC_API_KEY` line in `.env` is your Claude API key, which the server uses for model calls. The `ant` CLI is a client of your server, so it has to send the server API key, stored as `CMA_SERVER__API_KEY`. In a separate terminal in the `compose` directory, run:

```bash
export ANTHROPIC_BASE_URL=http://127.0.0.1:8400
export ANTHROPIC_API_KEY=$(grep '^CMA_SERVER__API_KEY=' .env | cut -d= -f2)
```

Never run `docker compose up` in that terminal. Compose would pass these two variables on, and the server would call itself in place of the Claude API.